**AWS SDK package 1.2.0 (TypeScript) and package.json imports**

Version 1.2.0 of the AWS SDK package in Anthropic's TypeScript SDK repository (`packages/aws-sdk` in `anthropic-sdk-typescript`) was released on 2026-12-09. It had one feature: support for importing package.json from each package. The package.json file is a package's manifest. This release followed 1.1.0 of 2026-10-22, which had added message threads.